**Q: As I understand it, Advantage Solutions picked Claude as one platform among others, with an outside firm's help. Correct?**

Yes. Working with Tenex, an AI transformation firm, Advantage Solutions chose Claude as one of the platforms to build around. Arman Hezarkhani, Managing Partner at Tenex, said his team worked closely with the retail services company "to explore single-player and multi-player AI opportunities." He tied the choice to the company's size: "With their scale and reach, Advantage needed a platform with enterprise-grade power and reliability." In his words, Claude was "one of the leading models we could stand up quickly at their scale." The selection followed the enterprise AI diagnostic that Advantage Solutions commissioned with Tenex in early 2026.